**Where the audit and rollback record of agent memory lives**

Reviewing how an agent's persistent memory changed, or returning it to an earlier state, depends on a record of each change. Claude Managed Agents, a beta product, keeps that record as immutable snapshots, taken once per mutation inside a memory store (the workspace-scoped container for memory that outlasts a session). These snapshots are called memory versions, and they can be recognized by IDs of the form `memver_...`.